Stitching together LangChain, pandas, and vector databases is the approach that one Claude marketplace listing sets against a single unified system. In that system, the listing claims, adding a row is enough to set off the entire pipeline of computed columns automatically. The system being described is Pixeltable, and the claim comes from the listing for the Pixeltable plugin on claude.com.